Long context pricing, listed on Anthropic's Pricing page, applies to Claude models whose prices change with prompt length. For such a model, a rate derived from the Usage and Cost Analytics API gets an extra verification step. After dividing amounts from `/v1/organizations/analytics/cost` by token counts from `/v1/organizations/analytics/usage`, check the result against the Pricing page before using it in a cost audit.